**Reusing the runner's secret to start sessions**

Dmitri is a platform engineer at a media company. His pipeline already holds the secret that lets the team's runners join their Claude Code setup, and he figures the test script can present the same value when it starts a session.

That value is the environment secret of a self-hosted environment, the feature that runs Claude Code cloud sessions on a runner image the team maintains (public beta on Team and Enterprise plans). It authorizes one thing: a runner registering with the environment. It doesn't authorize creating sessions, so `claude -p` dispatch from CI doesn't accept it.

Dmitri needs two separate credentials. The runner receives the environment secret through `SELF_HOSTED_RUNNER_ENVIRONMENT_SECRET`. The `claude -p ... --environment` and `claude -p ... --cloud` calls use a claude.ai OAuth token, obtained by running `claude auth login` on a long-lived CI host.